**Q: When is it worth spelling out steps for Claude rather than only describing the result I want?**

Process steps, the specific steps a prompt gives Claude to follow before its final response, are particularly valuable in four situations:

- Troubleshooting complex problems
- Decision making scenarios
- Critical thinking tasks
- Situations where you want Claude to consider multiple perspectives

They fit these cases because steps make Claude think through different options and considerations before it answers. Analyzing why a sales team's performance dropped is one example. Describing the result you want is the other approach, called quality guidelines, and it works well for almost any prompt. Professional applications often use the two approaches together.